**Q: A colleague told me the FDA template in Anthropic's clinical-trial-protocol skill makes a Certificate of Confidentiality mandatory for every study. Is that what it says, and what does the certificate do?**

A: The template doesn't say that. Section 10.1.3 of FDA-Clinical-Protocol-Template.md, in the anthropics/healthcare repository, states: "For some studies, a Certificate of Confidentiality (CoC) may be necessary." The related example text is likewise headed "Certificate of Confidentiality (if applicable)." As for its purpose, the template explains that a CoC protects researchers and research institutions from being forced to provide identifying information on study participants to any federal, state or local authority.